**Update a Telemetry Destination: curl pattern for Google Cloud (Anthropic managed)**

Update a Telemetry Destination modifies an organization's OpenTelemetry destination: its settings, its state, or the workspaces it covers. Through Google Cloud (Anthropic managed), curl calls the project's `claudeOrganization/invoke` URL with a bearer token from `gcloud`:

```bash
curl https://claude.googleapis.com/v1/projects/$ANTHROPIC_GOOGLE_CLOUD_PROJECT/locations/global/claudeOrganization/invoke/v1/organizations/telemetry_destinations/$DESTINATION_ID \
    -H 'Content-Type: application/json' \
    -H 'anthropic-version: 2026-10-21' \
    -H "Authorization: Bearer $(gcloud auth application-default print-access-token)" \
    -d '{}'
```

Replace the empty `{}` before real use, because an update has to send at least one field.